The pilot at a flower wholesaler ended, and nobody asks Claude about cold-storage stock anymore. Still, the cluster dashboard shows the connection's pods up and healthy, and the developer wonders when they will expire.

They won't. An MCP tunnel in Claude Enterprise stays in place until someone removes it. Its tunnel stack, the software installed on the cluster or host, keeps running, and the tunnel's tokens and certificate authority (CA) stay stored there.

Removal is permanent, so the wholesaler should be sure before starting. It takes four steps, and each one must be finished before the next begins:

1. Remove the connectors that point at the tunnel domain.
2. Stop the tunnel stack on every install.
3. Archive the tunnel.
4. Delete the stored credentials on every install.

An Owner or Primary Owner does the claude.ai work, and the developer runs the commands.